`type` and `name` identify the web search tool in a Claude Messages API request: `type` carries a version such as `web_search_20250305`, and `name` is `"web_search"`. Optional parameters tune it. `max_uses` limits the number of searches, `allowed_domains` includes results only from the listed domains, `blocked_domains` never includes results from the listed domains, and `user_location` localizes results. The two domain lists cannot be used together.

```json
{
  "type": "web_search_20250305",
  "name": "web_search",
  "max_uses": 5,
  "allowed_domains": ["example.com", "trusteddomain.org"],
  "user_location": {"type": "approximate", "country": "US"}
}
```